Dmitri works in VS Code on a Windows laptop. After Claude finishes answering, he sometimes gets an exit error with a huge number, `4294967295`, and he worries that his conversation is gone.

On Windows, the native Claude Code build can exit with code `4294967295` right after a turn completes. If that exit lands at a turn boundary, with no message waiting and no background task running, the Claude Code VS Code extension closes the session quietly and doesn't show the `Claude Code process exited with code N` error. The next message resumes the conversation. Before v2.1.273, the extension displayed the error for that exit at every turn boundary, even though nothing was lost. If Dmitri sees it in that situation, he is likely on a version before v2.1.273, and v2.1.273 or later handles it quietly.